**Baseline for a preserved-thinking migration**

The baseline for a preserved-thinking migration is two numbers, taken on the same test slice before any fix. The first is the share of conversations with at least one prefix break, a point where changed `system`, `tools` or earlier messages invalidate later `thinking` blocks on a model such as Claude Fable 5.2. The second is the turn at which each conversation first breaks. Record an existing eval score too, but it is a clean baseline only if those runs got no 400s from the check.